**Q: What memory limit do I need for a 2 GiB event read limit on self-hosted Claude Managed Agents? Or can I skip that and type the number into the settings file?**

Give the server's container a 10 GiB memory limit. For reference, 6 GiB yields a read limit of 1 GiB.

Don't take the shortcut. The event read limit, `limits.max_event_read_bytes`, is the most bytes of one thread's events that the server reads into memory, and raising only that setting can make a server run out of memory. With its default of `0`, the limit depends on the container's memory limit, so raising the memory limit is the way to support longer sessions. Afterward, the startup log's `event read limit` line shows the value in effect.